The **Errors** tab in Claude Code's `/plugin` panel shows why a plugin failed to load. You need it when the install summary printed after installing a plugin includes either `The plugin couldn't` or `Part of the plugin didn't load`. Both phrases indicate a load error, and the tab gives the reason behind it.